A live customer chat widget uses fast mode on Claude Platform, and its developer is adding a second model to answer whenever the first one declines. He wonders whether the second try runs at the same speed as the first, and whether he has to configure anything.

The second try is a fallback attempt, meaning another model takes over a refused request. Fallback interacts with fast mode, and Claude Platform has rules for which speed a fallback attempt runs at. The "Fallback with fast mode" page in the "Refusals and fallback reference" gives those rules, along with what to set for each way of falling back. He first identifies whether the widget uses server-side fallback or client-side fallback, then reads the settings that page gives for that approach.